**Q: Before I ask for help on a forum, what should I rule out in a misbehaving Zoom Video SDK app on Linux?**

Work through the quick diagnostic checklist in the Zoom plugin's Linux troubleshooting guide, part of anthropics/knowledge-work-plugins. For the environment, confirm that PulseAudio is installed and configured, `~/.config/zoomus.conf` exists, the Qt5 libraries are copied from the SDK, the Qt5 symlinks are created and LD_LIBRARY_PATH is set correctly.

For joining, check that the JWT is valid and unexpired, that the session name matches its `tpc` claim, and that the domain is `https://zoom.us` with the protocol.

In the code, verify that all delegate methods are implemented, subscriptions happen in the correct callbacks and heap memory mode is in use. The app should run a GLib main loop, not a while/sleep loop, and make SDK calls from the main thread only, using `g_idle_add` from background threads.